Seconds after a restart, a developer at a solar installer asks Claude to pull a customer's panel output, gets an answer, and declares the certificate change done. Some of the old pods are still running.

That test came too early. When a Claude Enterprise MCP tunnel switches to a certificate authority (CA) that setup added, two things precede the tool call test. First, an Owner confirms that the install's CA fingerprint matches the CA that setup added. Second, the rollout has to be complete: on Helm, no old pod may be left, and on Docker Compose, each added host must have the new server certificate.

The tunnel is tested with a tool call only after both hold. The result decides whether the old CA can be revoked, and revoking a CA makes requests fail immediately on any install that still uses it.